A Ralph loop keeps Claude Code working on one task inside the current session: each time Claude tries to exit, a Stop hook intercepts the attempt and returns the unchanged prompt. To end such a loop while it is running, the Ralph Loop plugin supplies a dedicated command described as "Cancel active Ralph Loop". That command is defined in `commands/cancel-ralph.md`, under `plugins/ralph-loop` in the anthropics/claude-plugins-official repository on GitHub.